**Users of our chat app hate waiting. Can a throttled Claude fast request switch to normal speed right away?**

Yes, if your code does the switch. Set `max_retries` to `0` on the first request with `speed: "fast"`, so the SDK skips automatic retries and fails immediately on a rate limit error. Catch that error and resend without `speed`. In Python:

```python
import anthropic

client = anthropic.Anthropic()
params = {
    "model": "claude-opus-5-5",
    "max_tokens": 1024,
    "messages": [{"role": "user", "content": "Hello"}],
}

try:
    message = client.with_options(max_retries=0).messages.create(speed="fast", **params)
except anthropic.RateLimitError:
    message = client.messages.create(**params)
```

On Claude in Microsoft Foundry, the deployment sets the speed, so retry on a deployment of the standard model instead. The fallback misses the prompt cache, and `max_retries=0` also disables retries for overloaded and internal server errors on that first call.